An egress proxy that demands authentication doesn't rule out running Claude Code cloud sessions in your network. In a self-hosted environment (public beta, Team and Enterprise plans, off by default), the runner is able to attach a `Proxy-Authorization` header to every connection it makes to that proxy. A runner started with `--agent-proxy-url`, however, can use neither of the proxy authorization flags, `--proxy-authorization-command` and `--proxy-authorization-file`.